A pottery-class booking chat keeps the conversation stored briefly, then asks for longer storage once a customer starts dithering over dates. The very next request costs far more than the ones around it. That spike is the price of raising the prompt cache duration from 5 minutes to 1 hour mid-conversation. Anthropic tested this on October 21, 2026, on Claude Fable 5.1, Claude Opus 5.5, Claude Sonnet 5.5 and Claude Haiku 5.5, using the Messages API with no tools, adaptive thinking and `high` effort. The first 1-hour request that added a turn read nothing and wrote the whole prompt at the 1-hour price, 55 times out of 55. The following 1-hour request read everything, 36 of 36. Resending with nothing added did not help: it read the 5-minute entries without extending them, and the same request 8 minutes later read nothing.